**A newsroom chat helper that quotes share prices**

Business reporters ask a newsroom helper on `claude-opus-5-6` for share prices while drafting stories. The developer's quote function covers only US listings and returns only a price, but nothing he sends to the Claude API says so.

A full tool `description` in the `tools` parameter supplies those limits:

```json
{
  "name": "get_stock_price",
  "description": "Retrieves the current stock price for a given ticker symbol. The ticker symbol must be a valid symbol for a publicly traded company on a major US stock exchange like NYSE or NASDAQ. The tool will return the latest trade price in USD. It should be used when the user asks about the current or most recent price of a specific stock. It will not provide any other information about the stock or company.",
  "input_schema": {
    "type": "object",
    "properties": {
      "ticker": {
        "type": "string",
        "description": "The stock ticker symbol, e.g. AAPL for Apple Inc."
      }
    },
    "required": ["ticker"]
  }
}
```

Each sentence answers one question: what the tool does, which inputs are valid, what comes back, when to call it and what it won't provide. The `ticker` parameter has its own description with an example.